Rules for `fallback` blocks in Resumable Messages (Claude API beta, header `resumption-2026-10-08`) cover two cases. One is a retry by the application: it sends `resumption.token` to another allowed model, with `messages` ending in the turn's complete blocks, and that model takes over the refused turn. The other is server-side fallback on a request that enables Resumable Messages. In each case, complete blocks go back as received, the beta header stays on later requests, skipped tool calls aren't run, and restarted text has its earlier copy removed from the display only.